A backend developer hosts a remote MCP server over HTTP, and its "list all orders" tool works for small shops but fails in Claude Code for the largest one. His gzip-compressed response is only a few megabytes, so size didn't seem to be the cause. It is. When a response from an HTTP or SSE (server-sent events) MCP server passes 16 MiB, Claude Code stops reading it and the request fails. The limit is measured after decompression, so the compressed size doesn't count.

It applies to one JSON response body, or to one event of an event stream. As the server's maintainer, he should return less data per response to stay under 16 MiB, for example by paginating results so that each call returns one page of orders.